**Parameters of the `computer_toolset_20260801` entry**

The entry named `computer_toolset_20260801` declares Claude's computer use tool, a client toolset whose desktop actions your application runs. It goes in the `tools` array of a Claude API request and accepts four parameters. `type` is required and carries the toolset's name as its value. The other three are optional: `configs` for settings on individual member tools, `cache_control` for a prompt caching breakpoint, and `allowed_callers`, whose only accepted value for this toolset is `["direct"]`.

```json
{
  "type": "computer_toolset_20260801",
  "allowed_callers": ["direct"]
}
```